**Worked example: an unattended job on the Claude Agent SDK for TypeScript**

A team runs a nightly job on a Windows machine. It loads many plugins, asks for structured output, and has nobody watching it. The job hits four problems in turn.

**Night one: the job fails to start.** The launch command line grew with every plugin. Version 0.3.261 added `pluginDelivery: 'initialize'`, which sends `plugins` over stdin so that the command line no longer grows with the plugin count. The release reported this as the fix for Windows start failures with many plugins.

**Night two: permission prompts have no one to answer them.** Version 0.3.259 added `permissionPrompts: 'none'` for this situation. It auto-denies permission prompts, and it does so without disabling the classifier that auto mode uses for permissions. The team's options now include:

```ts
pluginDelivery: 'initialize',
permissionPrompts: 'none',
```

The setting denies prompts and does not approve them, so a prompted action will not run.

**Night three: the run ends with `error_max_structured_output_retries`.** Version 0.3.260 changed these results to append the last error from the StructuredOutput tool. It also made validation errors name the offending key, the allowed values, and the actual length or count. The team logs the result and reads which key failed.

**Night four: the dashboard shows old rate-limit state.** Version 0.3.260 changed `rate_limit_event` to also re-emit during an exceeded window when 429 responses repeat, about once per 30 seconds per limit window. The team's stream consumer had kept only the first event. It now overwrites its stored state on each one.